Before executing a tool, a Claude API application may find that the input it received is not valid JSON, and its code needs to allow for that case ahead of running anything. Whatever it has already shown the user from the unfinished input should involve only reversible actions. These two precautions apply when eager input streaming, also called fine-grained tool streaming, is used on user-defined tools to display long inputs as they are written.